**We've conceded the same clause over and over this year. Am I right that the Commercial Counsel plugin notices a pattern like that and suggests changing our playbook?**

Yes, once the pattern reaches a set threshold. The playbook-monitor agent in the claude-for-legal Commercial Counsel plugin watches the deviation log and proposes playbook updates when a clause has been overridden 5+ times in a rolling 12-month window.

Its cadence is data-triggered. It runs after each deal-debrief, the agent that checks recently signed agreements for playbook deviations. To step through the pending proposals, run:

```
/commercial-legal:review-proposals
```